A sheet music service transposes whole songbooks. After one halt, new files keep appearing. After another, output dries up without a trace in the event stream.

Both patterns fit the primary thread of a Claude Managed Agents (beta) session with async tools, where open scripts keep making tool calls after a stop. New calls can still run after a `billing_error`, a `tool_use_limit_reached_error` (the tool use limit), or a `compaction_limit_reached_error` (the compaction limit). They can also run after another `exhausted` error that counts as a stop, meaning a `session.error` event whose `retry_status` has the type `exhausted`.

At the budget and after a refusal, new calls fail and have no event, which explains the silent case. One caveat covers billing: after a `billing_error`, the `auto` permission policy can deny a call because of the error.